**Supplying an API key through the environment in Rust**

A Rust program can get its Claude API key from the environment, with no key written in the code. Set the variable `ANTHROPIC_API_KEY` to the key, then build the client with the constructor that picks it up. In the Anthropic SDK for Rust, which is pre-release software in public beta, that constructor is `Client::from_env`:

```rust
use anthropic::Client;

let client = Client::from_env()?;
```